During the last minutes of big auctions, an online antiques house sees its Ruby bid-question assistant time out, though quiet hours are fine. Hundreds of questions reach Claude at once through a single shared client.

The cause can be queueing in the connection pool. In the Anthropic Ruby SDK, each `Anthropic::Client` instance has its own HTTP connection pool with a default size of 99. When every available connection is checked out, further requests wait for one to become free, and that queue time counts toward the request timeout. A timeout raises `Anthropic::Errors::APITimeoutError`, so a short `timeout` value has to leave room for the wait.

Sharing the client is still right. Because each instance brings its own pool, the recommendation in most settings is to create the client once per application:

```ruby
ANTHROPIC = Anthropic::Client.new
```